Imagine the new client certificate has been written to disk but the matching private key hasn't yet, and Claude Code happens to read both files at that moment. The two don't match, so Claude Code goes on using the pair it had before and tries reading again when the next failure occurs. That is Claude Code's handling of a half-written mTLS rotation.